# Glossary: deletion terms for EFS customer-owned storage

These entries cover Enterprise Frontier Safeguards (EFS, in beta) when it stores data in a bucket that your organization owns.

**Delete marker.** What a delete by Anthropic's maintenance role produces in an Amazon S3 bucket, because the bucket keeps versions. On Claude Platform, that role handles deletes under `slab/` and `media/`. The old version survives the delete.

**Lifecycle rules (Amazon S3).** The bucket rules that finish the job. They permanently delete each old version 3 or more days afterward, then remove the marker.

**Lifecycle rules (Google Cloud Storage).** The bucket's own rules, which delete each object of Sealed Safety Data after it's 28 days old. Don't change them.

**`ReviewExpiryDays`.** The only setting through which you should change an S3 bucket's lifecycle rules. Adding your own rule that expires or archives objects, or turning on S3 Object Lock, makes the bucket fail **Test setup** and Anthropic's daily check.

**`slab-manifest/`.** An S3 prefix whose objects build up over time. Anthropic's software never deletes there, and no lifecycle rule in the setup files does either. Leave the objects alone while a workspace uses the bucket.

**Draining.** The status of a bucket that a workspace used before and that none uses now.

**Storage destination.** The entry for your bucket on the Claude Console's Data retention page. Deleting it ends Anthropic's use of a **Draining** S3 bucket and is permanent. Claude Platform permits the delete only when Anthropic's records show that your organization uses Claude for internal tools alone. Claude Platform on AWS doesn't permit it once a workspace has used the destination.